**Q: How do I get a list of all the federation rules we've set up in our Anthropic org? Is there an API for that?**

Yes. The Claude API has a List Federation Rules endpoint: send a `GET` request to `/v1/organizations/federation_rules`. It returns the federation rules in your organization, the rules used for workload identity federation (WIF).

The full URL is `https://api.anthropic.com/v1/organizations/federation_rules`. You must authenticate with an OAuth access token that has the `org:admin` scope, because this endpoint rejects Admin API keys. A plain call also won't show everything: archived rules are left out unless you add `include_archived=true`, and results come in pages of 20 by default.